**Q: Which terms govern my data when I use Claude for Google Workspace?**

That depends on your plan. With Claude for Google Workspace, the beta add-on for Google Docs, Sheets and Slides, data on consumer plans is handled according to Anthropic's Privacy Policy. On team and enterprise plans, two other documents apply: Anthropic's Commercial Terms and its DPA. Check which kind of plan you are on first, then read the Privacy Policy if it is a consumer plan, or the Commercial Terms and DPA if it is a team or enterprise plan.